**When a build fails halfway, how do I make the error line show up at the right spot in the output I return to Claude?**

Merge the two streams when you create the shell. The Claude API's bash tool expects your application to run the command and return its output, stdout and stderr together, in a `tool_result` block. In Python, pass `stderr=subprocess.STDOUT` to `subprocess.Popen`:

```python
import subprocess

keys = ["ANTHROPIC_API_KEY", "ANTHROPIC_AUTH_TOKEN", "ANTHROPIC_IDENTITY_TOKEN"]
unset = [arg for key in keys for arg in ("-u", key)]
process = subprocess.Popen(
    ["/usr/bin/env", *unset, "/bin/bash"],
    stdin=subprocess.PIPE,
    stdout=subprocess.PIPE,
    stderr=subprocess.STDOUT,
    start_new_session=True,
    text=True,
)
```

With that setting, errors are interleaved with normal output in order. Reading `process.stdout` gives you one sequence of lines in which each error message sits where it occurred.